**Once Smart Embed is up in my CRM, how do I kick off a call or a text, and what comes back to my app?**

This is the Engage stage of the Zoom Phone lifecycle in the phone skill of the partner-built Zoom plugin, found in Anthropic's knowledge-work-plugins repository. Calls and SMS are started via `zp-make-call` or `zp-input-sms`. In the other direction, the app receives events: the `zp-call-*` family, `zp-sms-log-event`, and optionally AI, contact and notes events. Engage is the fourth of the seven stages, following Initialize UI, where the event handlers are registered, and preceding Persist, where event snapshots are saved.